**Q: Total beginner here. I'm following the Claude Cookbook example with LlamaIndex and one agent per document, and I can't see where my Claude API key goes. The line that creates the model has no spot for it?**

The key goes into an environment variable named `ANTHROPIC_API_KEY`. The Claude Cookbook recipe "Multi-document agents" (published March 2, 2024) sets it from Python before it creates the model:

```python
import os
os.environ["ANTHROPIC_API_KEY"] = "YOUR Claude API KEY"

from llama_index.llms.anthropic import Anthropic
llm = Anthropic(model="claude-opus-5-5")
```

Replace the placeholder text `YOUR Claude API KEY` with your real key. In the recipe, the LlamaIndex `Anthropic` class receives only the `model` argument, here Claude Opus 5.5, and the key isn't passed in that call.